**Q: My Claude Managed Agents agent gets handed a URL and just has to read the page. Do I need both web tools for that?**

Only `web_fetch`. In the prebuilt `agent_toolset_20260401`, `web_fetch` fetches content from a URL, so it is the tool for reading a page whose address is known. `web_search` searches the web for information and is how an agent finds pages in the first place.

Enable just the one that the job calls for:

```json
{
  "type": "agent_toolset_20260401",
  "configs": [
    { "name": "web_fetch", "enabled": true },
    { "name": "web_search", "enabled": false }
  ]
}
```

A job that must discover pages and then read them needs both.